After getting the new Claude experience, a person who had written instructions for Claude Cowork has a reason to review their settings. Text they entered as Global instructions in Cowork is then included in the account-wide setting that applies to all of their conversations with Claude. That setting is Instructions for Claude, and it should be checked to confirm that its contents match what the person intends.